A smart-building app listens only to its main agent's event stream. A helper agent asks to unlock a door, the request shows up promptly, yet the successful result never does.

In Claude Managed Agents (beta, header `managed-agents-2026-04-01`) with async tools, the helper is a subagent with its own thread. When its call waits on the developer's application, the call reaches the primary thread's stream immediately. A result that the server writes for it goes to the subagent's stream, so the app should look there.

Errors are different. If the server closes the call or the application denies it, the primary stream also receives a copy of the error result. That copy can arrive ahead of the call's event, so the app should check for an existing result and never start a call that has one. A call from an archived subagent thread might get no copy.